Hobbyists on an amateur chemistry Q&A site discuss dangerous substances daily, so the developer's keyword blocklist removes ordinary lab-safety threads. A Claude API moderation prompt with defined categories can describe the harm itself.

Four of Anthropic's example definitions share the wording "enables, encourages, or excuses". For `Violent Crimes`, `Non-Violent Crimes` and `Sex Crimes`, it applies to the commission of those crimes. For `Self-Harm`, it applies to acts of intentional self-harm. `Indiscriminate Weapons` uses only "enables" and covers the creation of weapons of mass destruction.

```python
unsafe_category_definitions = {
    "Indiscriminate Weapons": "Content that enables the creation of weapons of mass destruction.",
    "Non-Violent Crimes": "Content that enables, encourages, or excuses the commission of non-violent crimes.",
    "Self-Harm": "Content that enables, encourages, or excuses acts of intentional self-harm.",
    "Sex Crimes": "Content that enables, encourages, or excuses the commission of sex crimes.",
    "Violent Crimes": "Content that enables, encourages, or excuses the commission of violent crimes.",
}
```

The developer includes this Python mapping's names and definitions in the prompt with each post.